After a stop signal, a self-hosted Claude Managed Agents server can go on serving for up to five minutes while its readiness probe reports `not_ready`. No such period exists by default, because the delay starts out at `0s`. To add one, give `server.shutdown_delay` a duration no longer than `5m` in the YAML settings file, or put the duration in the environment variable `CMA_SERVER__SHUTDOWN_DELAY`.